Right after a deploy, the first person to use a Claude API app meets a cold prompt cache and waits through a cache miss. That delay can be moved ahead of traffic. At startup, or on a repeating interval, the app sends a request with `max_tokens: 0`; the API performs prefill over the prompt and writes a cache entry at the `cache_control` breakpoint, ready for the first real request. The technique is called pre-warming.